Every Monday the on-call roster changes at Kenji's hosting company, and someone edits a subgroup of the support team's Zoom chat channel by hand. Kenji wants a scheduled job that drops last week's engineers and adds this week's.

If the subgroup is a channel mention group, the Zoom Team Chat API manages its membership on a single path, as listed in the Zoom plugin's Team Chat reference in anthropics/knowledge-work-plugins:

```
/chat/channels/{channelId}/mention_group/{mentionGroupId}/members
```

The HTTP method decides the action. GET lists the members of the mention group (`listTheMembersOfMentionGroup`). POST adds channel members to it (`addAChannelMembersToMentionGroup`). DELETE removes members from it (`removeChannelMentionGroupMembers`). Kenji's job can call GET to see who is in the group, DELETE for the outgoing engineers and POST for the incoming ones, filling in both the `channelId` and the `mentionGroupId` each time.